**Live artifacts and other folders in a Claude Desktop on 3P export**

An export from Claude Desktop on third-party (3P), the zip file that a user imports on a new device, doesn't move live artifacts, which are interactive pages. To move them, an administrator copies the user's data instead. The export also skips the other folders that projects, tasks, and scheduled tasks in the Claude tab use. The user can copy those folders and choose them again, or ask the administrator for a copy.